Two strings, `"agent.thinking"` and `"agent.message"`, make up the listed values for the delta type in Claude Managed Agents. A developer reading the beta Sessions API reference on the Claude platform finds this pair defined together under a single type name, which is `BetaManagedAgentsDeltaType`.

```
"agent.message"
"agent.thinking"
```